**Decision guide: which Quality Supervisor analysis fits the question?**

The Quality Supervisor plugin in the Claude marketplace divides its analysis of Qase projects among named components. This guide matches four common QA situations to a component, using the descriptions in the plugin's listing.

**You want to know what isn't tested.** Choose `analyzing-test-coverage`. It identifies the places where a Qase project's test coverage is thin, and it is meant for questions about gaps, untested areas and missing tests.

**You suspect that some tests are unreliable.** The fit is `analyzing-test-flakiness`. It looks for genuinely flaky tests, meaning cases that both pass and fail. Tests that are simply broken are separated from those.

**A feature branch needs a testing plan.** Turn to `analyzing-change-impact`. After analyzing what the branch changes, it produces a QA-facing impact analysis along with a regression/new checklist, grounded in the project's existing Qase cases.

**You must decide what to automate first.** Use `prioritizing-automation-candidates`. Its ranking criterion is the manual QA time that automating a manual test case would save. It adds a recommended layer for each case, chosen from e2e (end-to-end), API and unit.

Coverage analysis and automation ranking answer different questions. The first reports where testing is thin, and the second orders manual cases that already exist. Change impact differs from the other three in its starting point, since it begins with a feature branch and relates the changes to the Qase cases on record.